Copy-pasting setup commands nearly cost a film-production company its working link between Claude and the shooting-schedule server. The developer was building a replacement on the same cluster, and every example command used the name that the live install already had.

When replacing an MCP tunnel marked "This is a beta tunnel" in Claude Enterprise, the new install gets a different name: `mcp-tunnel-3` goes wherever a step or command says `mcp-tunnel`. That substitution is for the new install only; the old one keeps its own name. The new install's files also live in a directory of their own. The developer then follows the Helm setup or the Docker Compose setup alongside the old install, all the way through the test tool call, before moving any connectors or members.